A flashcard app's agent builds vocabulary decks, and its developer wants the agent to send its own side requests to Claude for example sentences. His plan has three steps: lock the network down, swap the key for an access token, and keep that token in a vault, where the agent's other credentials are held.

None of those steps makes the plan acceptable. In Claude Managed Agents (beta), the agent should not be handed a credential for the Claude API. The rule covers API keys and access tokens alike. It holds in every environment, the sandbox configuration a session runs in, so choosing `limited` networking over `unrestricted` does not lift it. Placing the credential in a vault is not an exception either. The developer should leave the Claude API key and token out of what the agent is given.